To call Claude as one linked customer instead of as your operator service account, swap the credential for that customer's OAuth access token from Linked billing, a Claude Platform beta. Over HTTP it travels as a bearer token in `Authorization`, with no `x-api-key` header beside it. The `ant` CLI picks it up from `ANTHROPIC_AUTH_TOKEN`. The Anthropic Python SDK accepts it when the client is built, through `auth_token`:

```python
client = anthropic.Anthropic(auth_token=customer_access_token)

message = client.messages.create(
    model="claude-opus-5-6",
    max_tokens=1024,
    messages=[{"role": "user", "content": "Hello, Claude"}],
)
```